**Worked example: giving a Claude Managed Agents session an internal wiki**

A developer runs a wiki MCP server in a private network, exposed through an MCP tunnel (research preview on Claude Platform) with the domain `abcd1234.tunnel.anthropic.com`. The tunnel stack is already running, and its proxy's `routes` map sends the subdomain `wiki` to the server, which expects the path `mcp`.

She opens the Sessions page at `platform.claude.com/sessions`, selects the workspace that holds the tunnel, and clicks **Create session**. In the **Agent** dropdown she picks **Create new agent** and types a name, since this dialog box cannot attach MCP servers to an existing agent.

Under **MCP servers** she clicks **MCP server**, opens **Select a server** on the new card, and chooses her tunnel from the top of the list. It shows up because it is in this workspace and has an active CA certificate. She then fills in two fields:

| Field | Value |
| --- | --- |
| **Subdomain** | `wiki` |
| **Path** | `mcp` |

The **Resolves to** line now reads `https://wiki.abcd1234.tunnel.anthropic.com/mcp`, which matches her route. Her wiki server requires no authentication, and the environment she selects shows no warning, so neither needs further work.

Before finishing, she removes the vaults this session does not need from **Credential vaults**. Had one remained, she would have selected the checkbox confirming that she is authorized to use it. Clicking **Create session** saves the agent and opens the session. As a test she asks the agent to use one of the wiki's tools and looks for a tool call followed by its result.